Having just added Anthropic's browser extension, Noor, who maintains a small charity's website, opens her terminal and wonders how to start a session in which Claude can actually reach the browser.

In the Claude Code CLI, the `--chrome` flag starts a session with Chrome connected through the Claude in Chrome extension:

```bash
claude --chrome
```

The first time Noor launches with Chrome, Claude Code shows a one-time dialog. It introduces the integration and explains how site permissions work, and she presses Enter to continue. After that she can give Claude a browser task at the prompt. This needs extension version 1.0.36 or later, a direct Anthropic plan (Pro, Max, Ultra, Team, or Enterprise), and a `/login` sign-in. API key authentication, `claude setup-token` tokens, third-party providers, and WSL aren't supported.